A desktop engineer at an insurance company rolled out a Claude Code policy through Intune and then turned on stronger isolation for Cowork in the Claude Desktop app. Afterward, the device rules no longer reached Claude Code in those sessions.

When the Claude Desktop managed configuration sets `requireCoworkFullVmSandbox`, Claude Code runs inside a virtual machine, and neither the device's MDM policy nor its managed settings file is present there. Remote Cowork sessions are similar: they run on Anthropic-managed VMs, so Claude Code finds no device policy to read. Server-managed settings can't fill the gap, because Claude Code never fetches them from the claude.ai admin console in a Cowork session. Device policy reaches Claude Code in Cowork when the session runs on the user's machine, where it is read by default. She should weigh that before requiring the full VM sandbox.